**The Frontend Aesthetics Guide in the Long-Horizon Coding Agent Demo**

Anthropic's GitHub repository `anthropics/riv2025-long-horizon-coding-agent-demo` was built for the AWS re:Invent 2025 demo. It holds an autonomous agent system that builds full-stack applications from GitHub issues using AWS Bedrock AgentCore and the Claude Agent SDK. The repository is now archived and no longer maintained, and its code is provided as-is for reference.

One of its files, `prompts/FRONTEND_AESTHETICS_GUIDE.md`, is a prompt guide about how a generated app looks. The guide claims that targeted prompting "dramatically improves Claude's frontend generation", a statement it makes about Claude without naming a model version. It offers blocks of prompt text, each of which can be used to produce more interesting frontend output.

Four blocks make up the guide, each wrapped in an XML tag:

- `<use_interesting_fonts>`
- `<use_interesting_themes>`
- `<use_animations>`
- `<use_creative_backgrounds>`

The `<use_animations>` block points Claude to modern CSS animations, transitions and the Web Animations API as the means of adding micro-interactions to the UI. Its authors write that "we want to surprise and delight users when the UI is first revealed", so the block puts particular weight on a beautifully orchestrated animation at first page load.

In `<use_creative_backgrounds>`, the instruction is conditional: where relevant, Claude should build a distinctive background that establishes atmosphere and avoid plain solid colors. Five core techniques are named for this. They are animated CSS gradients, layered pseudo-elements for depth, geometric patterns using CSS Grid, SVG patterns for scalable textures, and parallax effects with fixed positioning.